**Q: We build on the Claude Console, so I assumed our admins could look up plugins through the Plugins API like any other admin endpoint. Am I wrong?**

You are, unfortunately. The Plugins API, and with it the Get Plugin call (`GET /v1/organizations/plugins/{plugin_id}`), is limited to Claude Enterprise organizations. A Claude Platform organization, meaning one managed through the Claude Console, has no access to it. There is a second exclusion as well: an organization with HIPAA readiness enabled can't use the Plugins API either. Before writing code against the endpoint, confirm that the organization you want to query is on Claude Enterprise and doesn't have HIPAA readiness turned on.